Fatima's Model Context Protocol (MCP) tool lists the members of a community choir. The natural result is a list of people, and she wants to send it back as it is, with no wrapper around it.

MCP proposal SEP-2106 (created 2026-01-06, status Final) allows this. A tool result's `structuredContent`, the field that carries the returned JSON, accepts any JSON value validated by the tool's `outputSchema`, the schema describing its results. The value no longer has to be an object. If Fatima's `outputSchema` declares `"type": "array"` with matching items, her result can include:

```json
"structuredContent": [
  { "id": "u1", "name": "Alice" },
  { "id": "u2", "name": "Bob" }
]
```

Objects and primitives such as `"string"`, `42`, `true` and `null` are also accepted when they conform to `outputSchema`. Later protocol changes are not reflected in SEP-2106; the current MCP specification and changelog are authoritative.